**Can I validate Claude API file IDs with a fixed-length regex?**

*All my IDs look like `file_011CNha8iCJcU1wXNR6q4V8w`, so I planned a strict pattern check and a fixed-width column for them.*

Better not. The `id` in the Claude API's file metadata, such as the objects returned by `GET /v1/files`, is a unique object identifier, but both its format and its length may change over time. The example you quoted shows what an ID looks like, not a guaranteed shape. A strict regex or a column sized to that exact length could reject or truncate valid IDs later. Store the value as an ordinary variable-length string and hand it back to the API exactly as you received it.